**Q: Where in a referral email should I mention the person who referred me, and do I need to ask them first?**

The outreach-composer skill in Anthropic's Small Business plugin answers both parts. Name the referrer in the first line. The skill's reasoning is that burying the name in paragraph two wastes the only real advantage a referral sequence has. Before sending, though, confirm that the referrer is happy to be named. The skill warns that using someone's name without asking can cost the business owner a relationship worth more than the deal being pursued.